An organization admin opens the Claude Console to enable HIPAA readiness and finds the **HIPAA compliance** card gone. If the company earlier confirmed that this organization doesn't process protected health information (PHI), Anthropic has a record of it, and HIPAA readiness is unavailable there. Anthropic adds that record when the confirmation is made to get Enterprise Frontier Safeguards (EFS, whose zero data retention arrangement is in beta). Workloads with PHI need a different organization. EFS workspaces must not receive PHI, because EFS isn't a HIPAA-eligible service and the Business Associate Agreement (BAA) doesn't cover it.